Some items lack enough sales history to say how fast they sell or when they will run out. Such items are to be reported individually by SKU, not papered over with made-up numbers. That rule comes from inventory-planner, the reorder skill in Anthropic's small-business plugin, whose instruction reads: "Do not invent a velocity, a lead time, or a stockout date."